Before a quarterly review, the founder of a meal-kit startup is asked a hard question by an investor. When people turn to AI tools for answers, how often does the company come up, is it described warmly or coldly, and how does that stack up against its two biggest rivals?

Those three questions match what the Peec AI plugin claims to cover. According to its listing in the Claude marketplace, Peec AI monitors and analyzes a brand's visibility across AI search engines. The listing names three measures to track, which are visibility, sentiment and share of voice, and says they can be compared to competitors. Sentiment is the tone in which a brand is discussed, and share of voice is its portion of the attention relative to others.

The founder can add Peec AI through the "Add to Claude" button on its listing.